Picture turn forty of a support chat built on the Claude Messages API. The request could contain all the earlier exchanges, or it could contain one fresh user message plus the `id` of Claude's last response. The second form works when the system prompt, tools and conversation were uploaded once at the start and the server still holds them, which it does for a short time only. The API rebuilds the history, calls the model, and returns an ordinary message. This beta feature is named message threads.